A travel-itinerary chatbot shows users an estimated size for each request before running it. The team already stopped a 400 error on their chat calls by telling the API to discard stale reasoning, but the estimate call still fails on the same saved trips, and they have started guessing sizes from character counts.

The guess is unnecessary. Token counting on the Claude API takes the same control as Messages requests, `thinking.block_binding.prefix_mismatch_behavior`, and enables it with the same beta header. The control decides how to treat a thinking block that fails the prefix check because earlier content changed. Add this header to the counting request:

```text
anthropic-beta: thinking-binding-controls-2026-08-01
```

Then include the setting in the body:

```json
{
  "thinking": {
    "type": "adaptive",
    "block_binding": {
      "prefix_mismatch_behavior": "drop_block"
    }
  }
}
```

The API doesn't remember the setting between requests, so each request has to carry it.